**Getting Claude Code to send only standard tool fields**

An LLM gateway whose upstream refuses `strict`, `defer_loading`, `context_management`, `output_config.task_budget` or `output_config.format` can be accommodated with one Claude Code setting. With it, tool definitions keep `name`, `description`, `input_schema` and `cache_control` and lose the beta schema fields, and the other listed fields disappear from the body, among further pre-release items. Dropping `output_config.format` needs v2.1.287 or later. One side effect is that MCP tool search turns off and all MCP tools load upfront, unless a managed settings override applies. The setting:

```bash
export CLAUDE_CODE_DISABLE_EXPERIMENTAL_BETAS=1
```